# Worked example: what browser use handlers take in and return

With the Claude API's browser use tool (`browser_toolset_20260801`), your application supplies a handler for each member tool, the individual operations in the toolset. The Python stubs below show the inputs and outputs; a real version would call browser automation.

```python
def click(target):
    if target["type"] == "ref":
        return f"clicked {target['ref']}"
    return f"clicked at ({target['x']}, {target['y']})"

def capture_screenshot(png_base64):
    return [
        {
            "type": "image",
            "source": {
                "type": "base64",
                "media_type": "image/png",
                "data": png_base64,
            },
        }
    ]
```

Suppose Claude sends a `tool_use` block with `"name": "left_click"`, `"toolset_name": "browser"` and `"input": { "target": { "type": "ref", "ref": "ref_3" } }`. The member comes from `name`, and `input` contains only the parameters of `left_click`, without any `action` field. The application passes `input["target"]` to `click`, which returns `clicked ref_3`.

The branch in `click` is needed because a target has two possible forms. One is an element reference, a label such as `ref_3` obtained from `read_page` or `find`. The other is a viewport coordinate given as `x` and `y`. A handler that reads only `ref` breaks when a coordinate arrives.

The two stubs also return different types. `click` yields a string, as handlers for `navigate`, `read_page` and `type` can. `capture_screenshot` yields a list holding an image block of the viewport. Either value can be assigned directly to the `content` of a `tool_result`, which accepts a string or a list of content blocks.

The list form also suits `navigate` in production. Navigation and tab-management results include a `browser_state` block describing the tabs, so a `navigate` result can hold a text block followed by that block.